`stream=False` has no place in a `messages.parse()` or `beta.messages.parse()` call on the `anthropic` Python SDK 1.x, because `parse()`, the structured-output helper, lost its `stream` argument. Deleting it is the whole upgrade for such a call. The other arguments, including a type like the Pydantic model `Order` in `output_format`, stay as they are.

```python
# 0.x
result = client.messages.parse(..., output_format=Order, stream=False)

# 1.x
result = client.messages.parse(..., output_format=Order)
```